**Unreadable Secrets fail a direct-path CMA template**

If a sandbox container references a Secret or ConfigMap that cannot be inspected, it is assumed to hold the CMA environment key, and an unreadable Secret is also assumed to be of type `kubernetes.io/service-account-token`. Either assumption fails the template. The key may not reach any container through an env of that name, valueFrom, envFrom or a mount, and token Secrets may not arrive by mount, envFrom or env valueFrom. `CMA_DISPATCHER_URL`, `CMA_SA_TOKEN_FILE` and `CMA_CA_FILE` are reserved for `fetch`. `cma-dispatcher` applies these rules in its preflight for the direct path, where it creates Sandboxes itself.